Path prefixes on `storage.googleapis.com`, set on a Google Cloud connection in Claude Tag's federated agent access, limit the request paths that Claude can use on the Cloud Storage host. They have a side effect: the Cloud Storage JSON API can't find objects with a slash in their name, and `gcloud storage` can't read objects in folders. To reach those objects, also list the bucket's XML API path, such as `/example-reports/` with the trailing slash, under **Path prefixes**, and have Claude use the XML API.